A team improving an invoice-extraction tool built on Claude opens a winning round's diff and finds that every hunk points at a working copy under `.claude/hillclimb/`. Nobody can apply it to the repository without rewriting the paths.

In the `/claude-api hillclimb` workflow, which iterates on an app against a fixed eval, each round has a directory `vN/`, and `vN/change.patch` is the round's record of what changed. The full report viewer renders the same file in its diff drawer, opened by clicking a variant row in Summary.

For that reason the patch should be cut against the real source paths, not a scratch copy, so each hunk reads as an edit the team can apply directly to their repo. When the loop is iterating on a temporary copy of the extraction prompt, the original file is the one to diff.